**Q: I noticed an `openshell-policy/` folder alongside the OpenShell demo for Claude Managed Agents. What does it add?**

In Anthropic's claude-quickstarts repository, `openshell-policy/` builds on the `openshell/` self-hosted demo, which runs each session in an NVIDIA OpenShell sandbox, through that demo's policy hook. Each kind of agent gets a ceiling that a person signs. The agent starts with the least access, and from there it grows, promotes and shrinks its network rules, with OpenShell's prover deciding every change. The demo also adds three things: a kill switch, a ledger of every policy decision, and a record of the connections that OpenShell allowed and denied.